**Should I always launch Claude Code with `--dangerously-skip-permissions` so long jobs never stall?**

Not as a general habit. The advice to bypass prompts is given specifically for long-running tasks in sandboxed environments. There, either of these flags avoids permission blocks:

```
--permission-mode=dontAsk
--dangerously-skip-permissions
```

Claude Code's own sandbox runtime, with file and network isolation, is something you opt into with `/sandbox`. It is off by default and may be disabled by your organization's policy.

For cutting down prompts otherwise, the recommended alternative to skipping permissions entirely is `/permissions`. It pre-approves common safe commands, so you see fewer prompts and keep an auditable allowlist.